**Q: Our desktop app is .NET. How do we get Zoom Video SDK video into WinForms, and what changes if we move to WPF?**

For WinForms, the `video-sdk/windows` skill in the partner-built Zoom plugin for Claude describes reaching the C++ Zoom Video SDK for Windows through a C++/CLI wrapper. The app uses the Raw Data Pipe, the rendering path that delivers YUV frames to the application, converts them from YUV to Bitmap, and uses InvokeRequired for thread marshaling. A WPF app keeps the same wrapper and adds a Bitmap-to-BitmapSource conversion, the Dispatcher for thread marshaling, and Freeze(). The skill's `examples/dotnet-winforms/README.md` covers both frameworks.